Rule R5, "Required pedagogical infrastructure", in the math reference of Anthropic's `k12-lesson-differentiation` skill requires four elements in every differentiated lesson. The formative check is a tiered exit ticket or mid-lesson prompt, not "monitor students." The anchor activity is a task for early finishers. Flexible-grouping language keeps tier assignments revisable. Per-level misconception notes give the error pattern, a teacher prompt and a small-group signal, and they are sourced from the Learning Commons Knowledge Graph when available.